Meeting prep, deal strategy and territory prioritization are tasks for which sales staff may need deep, contextual knowledge of their accounts. A plugin in the Claude marketplace is designed to supply that knowledge directly inside Claude to sales development representatives (SDRs), account executives (AEs), account managers (AMs) and revenue leaders. That plugin is Actively, which gives access to Actively AI's per-account agents.